**A pairing session: porting an EFS design from Claude Platform to Amazon Bedrock**

Two engineers at a company that serves Claude to its own customers ("end customers") through Amazon Bedrock compare notes on Enterprise Frontier Safeguards (EFS), which keeps retained prompts and responses in customer-controlled storage.

**Tomás:** The general EFS pages keep mentioning workspaces. How much of that carries over?

**Lena:** They describe Claude Platform, so we read them with five substitutions. Two concern workspaces, one is about storage, and two involve Safety Cases.

**Tomás:** Workspaces first.

**Lena:** A workspace with EFS on maps to the end customer's Bedrock project, the one linked to their user profile. A workspace without EFS maps to sending requests without a project.

**Tomás:** And the storage setup steps?

**Lena:** We do those through AWS. The bucket and key are saved on each project with `aws bedrock put-project-data-retention-storage`, not on the account.

**Tomás:** Remind me what a Safety Case is and how we fetch one.

**Lena:** Automated review produces one when it finds possible misuse, and it lists the flagged transcripts. On Amazon Bedrock it comes only as a file, placed in the bucket under `review-cases/`.

**Tomás:** A file can sit unnoticed. What tells us it landed?

**Lena:** S3 event notifications. They take the place of the new-Case alerts described for Claude Platform. We need them working, because whoever holds the bucket should save a response as `review-responses/CASE_ID.json` within 7 calendar days of the Case's arrival.

**Tomás:** So my list reads: project, no project, storage through AWS, Cases as files only, S3 event notifications.

**Lena:** Those are all five.